The storage destination that you connect for Enterprise Frontier Safeguards (EFS, beta) on Claude Platform on AWS can't be deleted once a workspace uses its bucket. From that point the bucket is tied to the organization, and you should treat the tie as permanent. The workspace setting is restricted too: after a bucket is saved under **Safety Case and Transcript storage**, it can't be cleared while the workspace stays on EFS. To move to another bucket, ask your Anthropic account team first.